**Q: Our stack is `claude-sonnet-5-5` plus `claude-opus-5-6`. A teammate says the refusal-retry discount is only for Fable and Mythos models. True?**

Your teammate is mistaken, and both of your models are covered. The discount is fallback credit, a beta Messages API feature (`fallback-credit-2026-07-01`) in which a refusal returns a token that lowers the bill for retrying on another model. Ten models are listed as supported:

- Fable: `claude-fable-5-2`, `claude-fable-5-1`, `claude-fable-5`
- Mythos: `claude-mythos-5-2`, `claude-mythos-5-1`
- Opus: `claude-opus-5-6`, `claude-opus-5-5`, `claude-opus-5`
- Sonnet: `claude-sonnet-5-6`, `claude-sonnet-5-5`

Remember that the retry itself must go to a permitted fallback model within 5 minutes, with the beta sent on both requests.